Searching for content, getting answers, viewing analytics and taking action with personalized guidance are the four things that one plugin in the Claude marketplace offers its users. That plugin is Highspot by Seismic. Its page, claude.com/marketplace/plugins/highspot, carries an "Add to Claude" link and sums up the offering in the line "Search, share content, and take action to win deals."